The options table is the record of levers kept by a measured latency-optimization search on a Claude API workload, a staged search in which many changes are weighed against each other on an eval. It gives one row to each lever looked at, a lever being any change that might cut latency, such as caching or a different model. Five columns describe every row:

`Option | What it moves | Status | Result: seconds, quality, cost | Note`

A lever that was considered but never run still gets its own row.